**A while back I copied all our org plugin marketplaces into a group's permission policy. Now they're in both places. Which settings win, and should I clean this up?**

In the Enterprise Admin Console for Claude Desktop 3P, when the same marketplace is in both a policy's list and the organization-wide list, the group gets it with the settings from the policy's list. Keep a copy in the policy only if the group needs different settings for that marketplace.

If the group should get all of the organization-wide marketplaces, update the policy once. Select **Also include the organization’s marketplaces**, remove the copies from the policy's list, and click **Save changes**. Marketplaces that you add organization-wide later then reach the group too.